**An earlier Opus version that may advise a later one**

A lower version number does not always disqualify an advisor in the Claude API's beta advisor tool. This request fragment, with the executor at the top level and the advisor in the tool, is a valid pairing:

```json
{
  "model": "claude-opus-4-8",
  "tools": [{"type": "advisor_20260301", "name": "advisor", "model": "claude-opus-4-7"}]
}
```

Swapping the two values, or using one of them twice, is valid as well. Eleven more advisors fit: Opus 5, 5.5 and 5.6, Sonnet 5.5 and 5.6, and Fable and Mythos 5, 5.1 and 5.2. That 13-model list belongs jointly to the `claude-opus-4-7` and `claude-opus-4-8` executors.